**Q: Checking my memory: in the NIH/FDA protocol template, the Synopsis endpoints line up with Outcome Measures on clinicaltrials.gov, correct?**

Correct. The NIH/FDA clinical trial protocol template in Anthropic's clinical-trial-protocol skill says that the endpoints in the Synopsis (Section 1.1) align with Outcome Measures in clinicaltrials.gov. Objectives have a different counterpart, since they align with Primary Purpose in clinicaltrials.gov. The template also asks for consistency inside the protocol itself. The Synopsis includes the primary and secondary objectives, which should be the same as the objectives contained in the body of the protocol. It includes the primary endpoint and the secondary endpoints too, and these should be the same as the endpoints given in the body.